Twenty-five is the number of published artifacts that a local session can keep under watch at once in Claude Code 2.1.299. Before that release, a local session stopped at 10, so the ceiling rose by 15. The changelog for Anthropic's terminal coding tool records the increase as an improvement to the feature it calls artifact watching.